One server in the back office of a community radio station gives Claude access to its program archive. The volunteer who maintains it has a replacement credential after a leak and needs to know which file takes it, and with what ownership.

On a Docker Compose install of a Claude Enterprise MCP tunnel, the connect token belongs in `data/connect-token`. From the install's deployment directory, run:

```bash
(
  sudo -v && printf 'Connect token: ' && read -rs TOKEN; echo
  [ -n "$TOKEN" ] && printf %s "$TOKEN" |
    sudo install -m 0400 -o 65532 -g 65532 /dev/stdin data/connect-token &&
    sudo ls -l data/connect-token
)
```

The command reads the token silently and writes it with mode `0400`, owned by user and group `65532`. The closing `sudo ls -l data/connect-token` should list the current time and a size above zero. Recreating the `tunnel-client` service comes next.